Wrongful termination in violation of public policy varies by state, according to the element templates for the claim-chart skill in Anthropic's claude-for-legal repository, which treat California's *Tameny* formulation as representative. The baseline has four elements: an employer-employee relationship; termination, or constructive discharge; violation of a fundamental public policy tethered to a statute or constitutional provision; and damages. The user's own jurisdiction supplies the controlling elements, which need confirming before mapping.